**MCP prompts compared with free-form input**

Prompts in the Model Context Protocol (MCP) give users an alternative to unstructured natural language input. A prompt is a reusable template from a server, and using one has three parts. The user selects a template such as "Plan a vacation". The user then supplies structured input, for example New York to Barcelona, June 15-22, $3000 and 2 travelers. Finally, the workflow is executed consistently on the basis of the template.